**Q: What's the "House style" bit of the privacy-legal setup interview about?**

"House style" is Part 3 of the cold-start interview in the privacy-legal plugin, part of Anthropic's claude-for-legal GitHub repository. The cold-start-interview skill runs this interview to learn how a privacy team works and records the answers in a practice profile that the plugin's other skills read. Part 3 is budgeted at 1-2 minutes and covers two kinds of work: privacy impact assessments (PIAs) and data subject access requests (DSARs). The PIA answers feed the `/pia-generation` skill, and the DSAR answers feed the `/dsar-response` skill. You start the whole interview with:

```
/privacy-legal:cold-start-interview
```